On Aug 27, 2026, Anthropic's Claude changelog announced a research preview aimed at letting AI agents safely operate physical devices in labs and manufacturing. The release was marked Beta, and anyone who wanted to use it had to apply for access. The subject of that announcement was the Model Hardware Standard, abbreviated MHS, which the changelog described as a shared specification.